**Copy, don't install: Claude Agent SDK session store examples**

No published package provides the Claude Agent SDK's example adapters for mirroring session transcripts to external storage, so they cannot be added as a dependency. The code is meant to be copied into your own project and changed to fit, and the client library for your backend is installed separately. Pick the example by storage type, choosing whichever is nearest to what you run: the object-store one (S3), the key-value one (Redis), or the one for relational databases and document stores (Postgres). These are the reference `SessionStore` adapters in the TypeScript and Python SDK repositories.